**`IZoomVideoSDKCanvas` and `subscribeWithView`**

`IZoomVideoSDKCanvas` is the object behind the Zoom Video SDK's Canvas API on Windows. You obtain it by calling `GetVideoCanvas()` on an `IZoomVideoSDKUser`. Its `subscribeWithView(hwnd, aspect, resolution)` method makes the SDK render directly to your window and returns a `ZoomVideoSDKErrors` value, equal to `ZoomVideoSDKErrors_Success` when it works. `unSubscribeWithView(hwnd)` ends rendering. The partner-built Zoom plugin in Anthropic's knowledge-work-plugins repository gives this example:

```cpp
IZoomVideoSDKCanvas* canvas = user->GetVideoCanvas();

ZoomVideoSDKErrors err = canvas->subscribeWithView(
    hwnd,
    ZoomVideoSDKVideoAspect_PanAndScan,
    ZoomVideoSDKResolution_Auto
);

if (err == ZoomVideoSDKErrors_Success) {
    // Done! SDK is now rendering to your window
}

// To stop
canvas->unSubscribeWithView(hwnd);
```